**Q: I'm new to this and want to watch 2026-07-28 cancellation happen. Does the MCP Inspector come with something I can try it on?**

Yes, the Inspector repository ships a test server config for it. Clone and build, then start the server from the repo root:

```bash
git clone https://github.com/modelcontextprotocol/inspector
cd inspector && npm install && npm run build
cd clients/web && npm run test-servers:build && cd ../..
node test-servers/build/server-composable.js --config test-servers/configs/cancellation-modern-http.json
```

The server prints its URL on stderr. Connect to it on the modern era (the Inspector defaults to `legacy`, so change **Protocol Era** in **Server Settings**), run the `slow_task` tool, wait a few seconds, and click **Cancel**. The Inspector closes that call's SSE response stream, and the server's terminal reports how far the task had progressed when it stopped.